**Q: Quick way to tell whether my Claude Code session is really on Mantle?**

Run `/status` inside Claude Code and read the provider it reports. Mantle is the Amazon Bedrock endpoint that speaks the native Anthropic API shape, as opposed to the Bedrock Invoke API, and the label tells you which setup is live:

- `Amazon Bedrock (Mantle)` appears on the provider line when Mantle is active.
- `Amazon Bedrock + Amazon Bedrock (Mantle)` appears when the Invoke API and Mantle are both active.

The combined label corresponds to having both `CLAUDE_CODE_USE_BEDROCK=1` and `CLAUDE_CODE_USE_MANTLE=1` set, which lets one session without a gateway use the two endpoints side by side.